**Browsers are allowed through, but the desktop app still fails**

Tomasz runs the web gateway at an architecture firm. He opened `downloads.claude.ai` for browsers last week, yet designers still see repeated download errors in Claude Desktop on third-party (3P).

A browser-only rule isn't enough. Claude Desktop downloads its virtual machine workspace bundle and the Claude CLI binary (the agent helper behind chats, tasks, and Code sessions) from that host, which is one of its always required hosts. Tomasz needs to allow Claude Desktop itself, not only browsers, to reach `downloads.claude.ai`. The download follows the app's proxy settings, so those settings determine the route he has to check.

Inspection is the second thing to review. If a proxy or secure web gateway inspects this traffic, he must make sure that files from `downloads.claude.ai` reach the device complete and unchanged. A gateway can cut off a transfer partway or return its own page in place of the file.